# Design note: how AI Fluency for students is arranged

The Claude Academy course AI Fluency for students moves from a framework, to its applications, to personal commitments. It does this in three sections, and every section has 2 lessons.

**The framework comes first.** The opening section is called "Introduction and AI Fluency Framework". It summarizes the 4D Framework for student contexts. The four Ds are Delegation, Description, Discernment and Diligence, and the course as a whole applies them to student life.

**Applications sit in the middle.** "AI Fluency Framework applications for students" puts the four Ds to work in two areas, learning and career planning.

**Commitments close the course.** The last section, "Conclusion & badge", is about developing personal commitments for responsible AI collaboration and about maintaining agency. That subject matches an idea that the course emphasizes, being "the human in the loop". The phrase describes a person who holds on to agency, judgment and responsibility while working with AI systems. A related outcome is that each learner can create a personal AI collaboration policy.

**Credits and terms.** The course carries the notice "Copyright 2025 Rick Dakan, Joseph Feller, and Anthropic" and is released under CC BY-NC-SA 4.0. Partial support for the work came from the Higher Education Authority (Ireland), by way of the National Forum for the Enhancement of Teaching and Learning.